Two pieces of system text, such as a style guide and a reference manual, can be sent to Claude Opus 5.6 as separate text blocks with prompt caching applied. In PHP they form an array, and the final entry receives the marker. The Anthropic PHP SDK names that array `system:` and the marker `cacheControl`.

```php
$message = $client->messages->create(
    model: 'claude-opus-5-6',
    maxTokens: 16000,
    system: [
        ['type' => 'text', 'text' => $styleGuide],
        ['type' => 'text', 'text' => $manual, 'cacheControl' => ['type' => 'ephemeral']],
    ],
    messages: [['role' => 'user', 'content' => 'Summarize the key points']],
);
```